Before leaving for a month of field work, the only developer at a drone-survey company wants to know whether the credential behind its map-stitching agents will outlast the trip.

The agents run on self-hosted Claude Managed Agents on Kubernetes, using the environment key that the Helm charts created. That key is valid for 365 days, and its expiry is one command away:

```bash
kubectl -n cma describe secret cma-environment
```

If the date is within 60 days, he renews it from the top directory of the installed release's archive:

```bash
helm upgrade cma-server kubernetes/server/chart --namespace cma-server -f cma-server-values.yaml --wait
kubectl -n cma rollout restart deployment/cma-dispatcher
```

The server chart's upgrade stores a new key in the Secret only when the current key expires within 60 days, and nothing else renews it while he is away. The restart makes the dispatcher, which polls the server for work, read the new key.